**Q: Import fails with "That export was made in another organization. Choose an export made in this organization." It's my own data from my own old laptop, so why is it rejected?**

Being the same person on both devices isn't the only condition. To move data with an export and import in Claude Desktop on third-party (3P), both devices have to be in the same organization. They also need the same operating system (macOS, Windows, or Linux) and Claude Desktop 4.23118.0 or later for a full export.

When this message appears, ask your administrator to check that the old device and the new device are in the same organization. Keep the old device until the move is complete, because your data stays there.